The remote session messages endpoint of the Claude Compliance API, `GET /v1/compliance/apps/sessions/remote/{session_id}/messages`, returns a transcript only for a cloud session that has started. While the session's `status` is `pending`, no transcript exists, and the call answers 404 with `Remote session not found.` This case is temporary. Look up the session in `GET /v1/compliance/apps/sessions/remote`, read its `status`, and request the messages again after the value has moved on from `pending`.